An in-house lawyer at an online marketplace worries that a new feature review could approve something that contradicts what the company publicly told its users.

The privacy-legal plugin in Anthropic's claude-for-legal repository addresses this at setup. Its cold-start-interview skill asks for the current public privacy policy and tells Claude to extract every commitment from it, across five areas:

- data categories collected
- purposes
- retention
- third parties
- user rights

The skill treats these commitments as promises that the plugin's skill for privacy impact assessments (PIAs) needs to check against. The interview states the reasoning to the user: every PIA and every data processing agreement (DPA) has to be consistent with the policy. To put this in place, the lawyer runs `/privacy-legal:cold-start-interview` and supplies the policy as a URL or file when Part 4 asks for seed documents.